Many jobs have an interactive phase and a hands-off phase. An engineer might refine a refactoring plan with Claude Fable 5.2 over several exchanges, then leave the model to carry it out unattended. Those phases need not share one effort level, the setting for how much the model thinks and how long turns take. The planning and iteration can run at `medium`, and a higher level such as `high` can take over for the long run. Claude Fable 5.2 allows effort levels to be mixed this way in one workflow.